**Got a bare `400` creating a Claude Tag credential. No error code to match on. Where do I look?**

Start with field sizes. In the Claude Tag API (beta, Claude Enterprise organizations only), a Bundle credential request that falls outside any per-field limit returns `400` with no error code. The limited fields are `display_name`, `allowed_hosts`, `path_prefixes`, `headers`, a header's `name` or `value`, `username`, `password`, `key`, `private_key`, `jwt_lifetime_seconds`, `token_endpoint`, `issuer`, `audience`, `subject` and `scope`.

Typical slips are a ninth entry in `path_prefixes` (the maximum is 8) or a `jwt_lifetime_seconds` above 3,600. A full Bundle is different: reaching 100 credentials does return a code, `credential_limit_exceeded`. When the API refuses any field in an add request, it stores nothing.